`shared/cases.ts` and `shared/type-tests.ts` are the two common files of the Anthropic TypeScript SDK ecosystem tests. The first holds the SDK calls that every project runs; they throw on failure and use only web-standard globals. The second holds the `@ts-expect-error` checks that every project compiles. A project's own files just register the cases with its test runner or harness and add what is specific to that project, such as module resolution, runtime-specific uploads or extra compiler flags.